A leftover login to a Team or Enterprise organization makes Claude Code check that organization's Remote Control policy, even when your claude.ai plan is Pro, Max, or Ultra. Remote Control continues a local session from a phone or browser, and the stale sign-in can block it with "Remote Control is disabled by your organization's policy". The `/status` command reveals which plan and organization are in use. Running `claude auth logout` followed by `claude auth login` moves the sign-in to your current plan.